Hardcoding one level as the starting point for every Claude model undermines a tier comparison. The cheaper tier may default to a different level or support a different range than the model it replaces. The sound starting point after a step down is whatever default the new tier itself uses. Where a tier offers no way to adjust the level, there is just one configuration to evaluate, its default, because that tier lacks `effort` support.